**Recovery logic after a network blip**

*I'm writing retry code for a Claude Managed Agents client. My plan: on disconnect, reopen the stream and keep appending deltas to the partial text until the reply finishes. Sound right?*

That plan would leave the partial text stuck, because event deltas (the beta live preview of the agent's text) are not replayed after a drop. Recover in two steps: reopen the stream, and list the event history. For the session-level stream, the two endpoints are:

```
GET /v1/sessions/{session_id}/events/stream
GET /v1/sessions/{session_id}/events
```

The history includes any buffered events that were emitted while you were disconnected. If the `agent.message` your preview was waiting for came out during the gap, you'll find it there. Swap it in for the partial preview, since the buffered event is the authoritative record.